**Wiring probe versus engagement rate**

The wiring probe and the engagement rate answer different questions in a `/claude-api hillclimb` run. The probe is done up front, before the loop that tunes the Claude-powered app begins, and it proves that a mechanism can work. The engagement rate is its in-loop counterpart and proves that the mechanism did work in a given round. It is a leading indicator, such as how often the agent wrote to memory, called the tool or produced the artifact, and it is tracked in a column of its own, apart from the score.